Searching the settings for a second address field, a developer at a marina-management company finds none. The model proxy has one route for complete replies and another for replies delivered piece by piece, and the berth-booking agents should use the second. A self-hosted Claude Managed Agents server with `inference.provider: gateway` needs only one address, because it builds the streaming URL from `inference.gateway.url` when `inference.gateway.streaming` is on.

With the `bedrock-invoke` format, the streamed call goes to the configured URL with `-with-response-stream` added at the end. With `vertex-raw-predict`, the server replaces `:rawPredict` with `:streamRawPredict`.

```yaml
inference:
  gateway:
    format: vertex-raw-predict
    url: "https://gateway.example.com/m/{model}:rawPredict"
    streaming: true
```

Streamed calls here go to `https://gateway.example.com/m/{model}:streamRawPredict`, with the model ID filled in. Keep `:rawPredict` in the configured value, and do not type `:streamRawPredict` there yourself.